Halfway into setup, a paralegal named Oona notices that the first questions are about her and her tools rather than about privacy law. She worries that a wrong answer will lock her out of features she needs.

She has reached Part 0 of the `cold-start-interview` skill in the privacy-legal plugin, from Anthropic's claude-for-legal GitHub repository. The part is titled "Who's using this, and what's connected," and it consists of three quick questions asked before the privacy specifics. They cover who uses the plugin day to day, the user's practice setting, and which connectors are available.

The skill's own description addresses her worry: these questions "shape how the plugin works, not what it can do." Her role, for example, changes how outputs are framed and headed, and her practice setting changes who the escalation steps point to.